**Our `vcrpy` recordings stopped picking up Claude API calls the week we upgraded the `anthropic` Python SDK from 0.x to 1.x. No import errors, no warnings. What am I missing?**

SDK 1.x sends its HTTP traffic through `httpx2`, the maintained, API-compatible fork of `httpx`. `vcrpy` works by patching `httpx`, so it loads normally but no longer sees the SDK's requests. The same quiet gap affects `respx`, `pytest-httpx`, Sentry's `httpx` integration and OpenTelemetry's `HTTPXClientInstrumentor`. Nothing fails loudly, which makes the problem easy to overlook.

The fix is one call that makes `import httpx` resolve to `httpx2` for the process:

```python
import httpx2

httpx2.alias_httpx()
```

Run it before `httpx` or any of those libraries is imported: at the top of an application's entry point, or in an early plugin under pytest.